# A conversation about a crowded tool list

Two engineers were discussing a `claude-opus-5-6` assistant built on the MCP connector, the Messages API beta that reaches remote Model Context Protocol servers without a separate client.

"We want an issue tracker server and a wiki server," said the newer engineer. "Does that mean two API calls?"

"One call handles both," her colleague said. "List two definitions in `mcp_servers`, each with `type` set to `url` and its own `url`, `name` and `authorization_token`. Then put one `mcp_toolset` per server in `tools`, linked by `mcp_server_name`."

"Both servers have a search tool. How does Claude decide?"

"When many tools are available, it selects from their names and descriptions. A description that only says 'search' gives it little to work with. One that says it searches open bug reports by keyword is clear and specific, and that kind of description improves selection accuracy."

She counted the tools and found dozens across the servers they planned to add later. He suggested considering `defer_loading` together with the Tool search tool, a pairing that surfaces only the relevant tools for each query.

"Is that setting all or nothing?"

"Each toolset has its own configuration," he said, and he wrote out a version that defers only the larger server:

```json
"tools": [
  {"type": "mcp_toolset", "mcp_server_name": "tracker"},
  {
    "type": "mcp_toolset",
    "mcp_server_name": "wiki",
    "default_config": {"defer_loading": true}
  }
]
```

He pointed out that the fragment shows only the two toolsets, and that the full request would also enable the Tool search tool. The `tracker` and `wiki` values had to equal the `name` fields in `mcp_servers`.